# Planning meeting minutes: can the greenhouse assistant use our own tools?

**Agenda item 1: platform.** The operations lead asked whether letting Claude call a `read_soil_moisture` function would tie the team to one cloud. It would not. Defining tools for Claude has stable status on the Claude API, Claude Platform on AWS, Amazon Bedrock and its bedrock-runtime variant, Microsoft Foundry, and Claude Models on Google Cloud in both the Anthropic managed and Google managed forms. The prototype needs a Claude API key and a working SDK or cURL setup.

**Agenda item 2: model.** The existing summarizer runs on claude-sonnet-4-6, which supports tool definitions. The other 4-series models that do are claude-opus-4-8, claude-opus-4-7, claude-opus-4-6, claude-opus-4-5-20251101 and claude-haiku-4-5-20251001. The model claude-mythos-preview is supported as well. One engineer wanted to start on a 5-series model, and the group recorded the eligible ones:

- Opus: claude-opus-5-6, claude-opus-5-5, claude-opus-5
- Sonnet: claude-sonnet-5-6, claude-sonnet-5-5, claude-sonnet-5
- Haiku: claude-haiku-5-5
- Fable: claude-fable-5-2, claude-fable-5-1, claude-fable-5
- Mythos: claude-mythos-5-2, claude-mythos-5-1, claude-mythos-5

**Agenda item 3: product.** The wiring depends on which product hosts the assistant. With the Messages API, the moisture tool is listed in the request's `tools`, and the application sends each reading back as a `tool_result` block. With Managed Agents, the tool is declared on the agent with `type` set to `"custom"`, and the application learns of a call through an `agent.custom_tool_use` event.

**Decisions.** The prototype will use the Messages API on claude-sonnet-5-6. A second engineer will sketch the event handling that a Managed Agents version would need, for comparison at the next meeting.